**Getting back to work after Claude Code stops responding**

An unresponsive Claude Code session does not have to be abandoned. Try cancelling whatever is running with Ctrl+C. Should that have no effect, closing the terminal and restarting may be necessary. To continue the interrupted session, return to the directory where it was running and enter `claude --resume`. The directory matters: run the command in the same one as before.